# Worked Example: Reading an MCP `Task` Object

In the MCP Tasks extension, a `Task` holds operational metadata about ongoing work that a client polls. The shape below follows SEP-2663 (created 2026-04-27, Final), which is a historical record, while the current MCP specification is authoritative. The values are illustrative.

```json
{
  "taskId": "example-task-id",
  "status": "working",
  "statusMessage": "Processed 40 of 200 items",
  "createdAt": "2026-05-01T10:00:00Z",
  "lastUpdatedAt": "2026-05-01T10:02:00Z",
  "ttlMs": 3600000,
  "pollIntervalMs": 5000
}
```

**Identity and state.** `taskId` is the stable identifier. `status` is `"working"` here, and its other possible values are `"input_required"`, `"completed"`, `"cancelled"` and `"failed"`. The two timestamps use ISO 8601. These four fields and `ttlMs` are required.

**How long the task lasts.** `ttlMs` counts integer milliseconds from creation, not from the last update. A value of 3600000 is one hour, so the TTL elapses at 11:00:00Z, after which the server may discard the task. A `null` value would mean unlimited. The number MAY change while the task exists.

**When to poll.** The optional `pollIntervalMs` of 5000 suggests five seconds between polls. Clients SHOULD honor it to avoid overwhelming the server, and a later response MAY carry a different interval.

**What to show.** The optional `statusMessage` gives progress in this example. It can accompany any status: the work that is blocked for `input_required`, a reason for `cancelled`, a summary for `completed`, or error details for `failed`. It MAY be exposed to the end user or the model.